A bike-repair chain prunes its service agent's oldest conversations every Friday afternoon, which is also when the job that reorganizes the agent's notes runs. Lately that job keeps ending in an error.

The job is a Claude Managed Agents dream (research preview on the Claude API), which reads a memory store and past sessions and writes a new store. Changing its inputs after creation can make it fail. Deleting an input session produces `error.type` `input_session_unavailable`, and archiving or deleting the input memory store produces `input_memory_store_unavailable`.

The 400 guard does not protect against this. While a dream is `pending` or `running`, that guard covers archiving the dream itself, not its stores. The pruning job should leave the input store and the input sessions in place until the dream's `status` is `completed`, `failed` or `canceled`.